**Stored ahead or typed in: delivering a setup token**

Whether a new setup token gets saved beforehand depends on the tool that deploys the Claude Enterprise MCP tunnel. Docker Compose operators skip storage and paste the token when the setup command prompts for it. Helm operators put it in Kubernetes first, inside the `mcp-tunnel` namespace (or the install's own name, if different), as a Secret called `tunnel-setup`. A research preview tunnel follows this split only if it runs release 3.0.0 or later.